Sofia leads an on-call rotation. Her workshop agent now produces an incident write-up, but she wants different content in it, and she would like the agent's team to know different things from the start.

In "Ship Your First Managed Agent", the Claude Managed Agents workshop in anthropics/cwc-workshops, participants do not edit files by hand. After a part passes, they may ask Claude Code for a change, and the workshop's CLAUDE.md names the file for each:

| Part | What it controls | File |
|---|---|---|
| 1 | What the commander is told | `prompts/commander.md` |
| 2 | How an investigator is briefed and what it hands back | `prompts/investigator.md` |
| 3 | What the team already knows | `memory-seed/*.md` |
| 4 | What the postmortem must contain and how it should look | `skills/postmortem-report/SKILL.md` |

The commander is Part 2's incident commander, with one investigator per alert page. Sofia's requests touch the Part 4 and Part 3 files.